Waiting is not always the answer after marking a customer for Enterprise Frontier Safeguards (EFS). If a feature on the user profile remains `inactive`, the platform follows the fix for a feature that stays inactive. If the status doesn't leave `pending`, the relevant fix concerns a mark under the zero data retention (ZDR) terms. If the EFS entry is empty (`null`, or `None` in Python and Rust, `nil` in Ruby, `Optional.empty()` in Java), it's a customer with no status. These symptoms are found by retrieving the user profile and reading `programs.efs` (`Programs.Efs` in C# and Go).